**Q: Model got 60% on our eval. Good or bad?**

That's hard to say without knowing what a competent human scores on the same tasks. The eval-audit-and-sweep skill from Anthropic's "Picking the Right Model" workshop includes a "human baseline" check in its audit checklist, which has Claude ask whether anyone has measured that number. The checklist's reasoning is that, lacking this anchor, it is difficult to tell whether 60% is impressive or embarrassing. It is equally difficult to tell whether the remaining 40% reflects limitations of the model or ambiguity in the tasks themselves.